**Q: I'd like to see which instrument vendors allotropy knows about before converting anything. Is there a quick way to print them?**

Yes. The instrument-data-to-allotrope skill in Anthropic's bio-research plugin (knowledge-work-plugins repository) uses the allotropy library as its preferred parser for producing Allotrope Simple Model (ASM) output. It shows how to import `Vendor` and loop over it:

```python
from allotropy.parser_factory import Vendor

# List all supported vendors
for v in Vendor:
    print(f"{v.name}")
```

Common values the skill names are `AGILENT_TAPESTATION_ANALYSIS` (for TapeStation XML), `BECKMAN_VI_CELL_BLU`, `THERMO_FISHER_NANODROP_EIGHT`, `MOLDEV_SOFTMAX_PRO` and `APPBIO_QUANTSTUDIO`. The skill notes that there are many more, so the printed list is the one to check for your instrument.